The TwinMind connector links Claude to TwinMind, an AI meeting memory app that captures and transcribes meetings. One of the things it lets Claude do is search the user's meeting notes and summaries. TwinMind's Claude marketplace listing gives a sample question, "What did we decide about the Q4 launch?", and says the answer is grounded in the user's actual conversations.